Mock data is needed for the unit tests of a 3D-printing service's log checker, and the developer wants the fake list of signing keys to resemble what Anthropic really sends, including the order.

The real response comes from `GET /v1/compliance/transparency_log/keys`, part of the Access Transparency transparency log (beta, so shapes can change). It has three top-level fields:

- `type`, always `transparency_log_keys`
- `origin`, the origin line that every checkpoint of the log carries, which is informational
- `log_keys`, an array that is never empty

A faithful fixture puts ECDSA keys first and keys of other algorithms after them. Inside each algorithm, the key that signs new checkpoints leads and the others follow, newest first. A fixture with one current and two older ECDSA keys plus one `ml_dsa_65` key is therefore ordered: current ECDSA, newer old ECDSA, oldest ECDSA, ML-DSA-65. An empty array is not a realistic fixture.